Self-hosted Claude Managed Agents has two routes to access, depending on your situation. If you need to request access, contact your Anthropic account team. If you already belong to a Claude Console organization that has access, sign in to the Claude Console at https://platform.claude.com and switch to that organization.